**Could someone give me a recipe for a sound train/test split? First time iterating on a Claude app with an eval.**

Train is the slice whose transcripts the analyzer reads to propose changes, and test is the unread rest.

1. Draw the split at random, stratified by each case's first tag, `tags[0]`. Never use baseline score.
2. Size train so that it holds enough failures to show a pattern, from a handful to a couple dozen. Get them by enlarging train, not by hand-picking. The analyzer can concentrate on those failures.
3. Run the baseline, meaning the unmodified app, and compare the train and test means.
4. If the means disagree by more than noise, re-draw the split before round 1.